Before approving a rollout of Claude in Slack, a finance controller lists three worries: runaway cost, the whole company piling in during a small pilot, and staff bringing in a tool the company doesn't want used. Polite instructions won't satisfy her. Claude Tag, which is Claude working in Slack on Team and Enterprise plans, has an enforced control for each worry. The spend limit stops new work in a channel once either of its limits is reached. The `Who can tag Claude` setting, on the Claude Tag page, decides who can use Claude Tag at all. A connector that the organization blocks under Organization settings › Connectors is stopped when a member's own claude.ai connectors serve that member's request in a channel. These differ from `How Claude participates` and muting, which are only guidance Claude Tag follows.